GL Reconciler is a plugin listed in the Claude marketplace at claude.com/marketplace/plugins/gl-reconciler. It is built for general ledger (GL) reconciliation, the work of checking the general ledger against a subledger. Its listing sums the plugin up in one line: "Finds breaks, traces root cause, routes for sign-off." A break is an item on which the two ledgers being reconciled do not agree.